**Effort on Claude Platform**

Effort is the Claude Platform setting that tells Claude "how hard to work." At low effort Claude generally reaches its conclusions faster. At high effort it deliberates, verifies and explores alternatives before it answers. Anthropic's article "Reducing cost and improving performance with Claude Platform" (September 8, 2026) treats effort as one of three main cost levers, alongside prompt caching and instructions, and warns that it can be set wrong in either direction.

The first error is assuming that higher is always better. High effort can cause over-thinking, in which Claude deliberates longer than the task warrants. This adds cost and latency and can degrade the quality of the answer, because deliberation only helps while there is still evidence to find.

The second error is a bias toward low effort. Set too low, Claude stops before it has gathered enough evidence. It makes fewer tool calls, so it may answer from the first search result instead of the third, and it thinks less on hard steps and skips the check it would normally run on its own. The resulting answer looks finished but rests on partial information.

Anthropic's figures for Claude Fable 5.1 on Humanity's Last Exam (without tools) show a steep curve with a diminishing last step. The model scored about 53% at low effort for about $0.30 per question and about 61% at max effort for about $2.23. The final step up to max added about half a point for 46% more cost. That gain fell inside the benchmark's run-to-run noise, so the extra spending bought no measurable improvement.